**Q: I'm trying to work out where the money goes in a knowledge-wiki run. My guess is the agents that go through all the documents, not the lead agent. Correct?**

Correct. In the knowledge-wiki quickstart from anthropics/claude-quickstarts, the extractor and analyzer agents read the whole corpus, and they account for most of the cost. Both run on `claude-haiku-5-5` by default. The model for the extractors (and the resolver) is overridden with `COOKBOOK_BUILD_MODEL`, and the model for the analyzers (and the organizer) with `COOKBOOK_CONSOLIDATE_MODEL`, so those two environment variables set the models for the agents behind most of the spending.